**Our proxy wants a login, so I was going to write `user:password@` into the proxy URL for Claude Desktop on 3P, as I do with other tools. We also have a SOCKS proxy as a backup. Will either work?**

No. Neither of the two proxy-pinning keys, `egressProxyUrl` and `egressProxyPacUrl` (Claude Desktop 1.44121.1 or later), accepts a SOCKS URL or a URL with embedded credentials. If the address in `egressProxyUrl` doesn't start with `http://` or `https://`, or it contains a user name and password, the app ignores the key and follows the OS proxy settings.

For a proxy that requires a login, run a local forwarding proxy on the device that authenticates to it, such as Cntlm or Px, and set `egressProxyUrl` to `http://127.0.0.1:<port>`.